**Allowing our own token host in a credentials file**

*Our Google credentials file has `token_url` pointing at a server that we run, and Claude Desktop refuses it. Can I allowlist that server?*

Yes. Claude Desktop 18.57950.2 and later, on 3P with Google Cloud's Agent Platform (formerly Vertex AI), refuse a file whose `token_url` or `service_account_impersonation_url` is outside Google's own services. To permit your organization's host, add it to `CLAUDE_CODE_GOOGLE_CREDENTIAL_HOSTS` in the `env` of the Claude Code managed settings on the device. Be careful with that change: new managed settings can replace Claude Desktop's policy, including the sandbox. Follow Anthropic's procedure "Add a key to Claude Code managed settings" when you make it. The other option is a credential helper, set with `inferenceCredentialHelper` in place of the file.